**One retry for a stopped turn or an unstarted session**

Whether a Claude Tag turn stopped mid-task or the session never began, the response in Slack is identical: mention `@Claude` in that thread. The wording tells you which case you have. A session that failed to start produces "Something went wrong starting a session. Try again in a moment." A rejected request produces "The API rejected the request as invalid, so I couldn't finish this turn. Mention me to retry.", which behaves like the catch-all "Something went wrong and I couldn't finish this turn" message.